Suppose a repository that calls the Claude API records no timings, and someone needs to measure how long its tasks take. New measurement code has to go somewhere, and there are two accepted places for it. It can be switched on by a flag, which applies when the application does no logging itself. Its usual place, though, is alongside the project's quality evaluation, in the eval's runner.